# Reading a Claude API error and deciding whether to retry

When a request to the Claude API fails, the response carries an HTTP status code and a JSON body. The body has a top-level `"type": "error"`, an `error` object holding a `type` and a `message`, and a `request_id`:

```json
{
  "type": "error",
  "error": {
    "type": "invalid_request_error",
    "message": "max_tokens: Field required"
  },
  "request_id": "req_011CSHoEeqs5C35K2UUqR7Fy"
}
```

Errors fall into two groups. A retryable error is one where sending the request again is appropriate. A non-retryable error needs something to be fixed first.

Six status codes are non-retryable:

- 400 `invalid_request_error`: the request format or parameters are invalid.
- 401 `authentication_error`: the API key is invalid or missing.
- 402 `billing_error`: there is a billing or payment problem.
- 403 `permission_error`: the action is not allowed for this credential.
- 404 `not_found_error`: the endpoint is unknown, or the model is not found or not available to your organization.
- 413 `request_too_large`: the request exceeds size limits.

Three status codes are retryable:

- 429 `rate_limit_error`: too many requests.
- 500 `api_error`: an issue in Anthropic's service.
- 529 `overloaded_error`: the API is temporarily overloaded.

The 429 carries an exception. Besides signaling too many requests, it is also returned when a monthly spend cap has been reached, and that spend-cap 429 is not retryable. The status code 429 therefore covers one case that should be retried and one that should not.

The example body above belongs to the first group. Its `error.type` of `invalid_request_error` corresponds to status 400, and its message reports that `max_tokens` was left out, so the request has to be corrected before it is sent again.